**Memo to new platform engineers: where dreams stand today**

Our agents run on Opus and Fable models, and several of you have asked about dreams, the feature that lets Claude review past sessions and produce a reorganized memory store. These are the terms to know before writing code.

*Status.* Dreams are offered through the Managed Agents API on the Claude API as a research preview. Access is requested at https://claude.com/form/claude-managed-agents. The required beta headers are `managed-agents-2026-04-01` and `dreaming-2026-04-21`.

*Models in our families.* A dream can run on Claude Opus 5.6, Claude Opus 5.5, Claude Opus 5, Claude Opus 4.8 or Claude Opus 4.7. On the Fable side, the choices are Claude Fable 5.2, Claude Fable 5.1 and Claude Fable 5. In code, the model is passed by ID, for example `model="claude-opus-5-6"` in the Python SDK's `client.beta.dreams.create` call.

*Throughput.* As long as the research preview lasts, dream creation falls under the default rate limits. If a job needs higher limits, the route is a request to support at https://support.claude.com.

*Data handling.* When someone asks how the feature is classified, give both answers. For HIPAA, dreams are not eligible, and no Managed Agents sub-feature is. For zero data retention (ZDR), dreams are not eligible either, except in the case of self-hosted Managed Agents under Legacy ZDR. The endpoints these terms apply to are `/v1/agents`, `/v1/sessions` and `/v1/environments`.